**I'd love a monthly table per model showing cache reads, web search and so on as separate lines. How do I get that in Python, and how many lines should I expect?**

Group the cost endpoint of the Usage and Cost Analytics API (beta) by model, cost type, and token type with the Python SDK:

```python
client = anthropic.Anthropic()

rows = client.beta.organization.analytics.cost.list(
    starting_at="2026-09-01T00:00:00Z",
    ending_at="2026-10-01T00:00:00Z",
    group_by=["model", "cost_type", "token_type"],
)

for row in rows:
    print(
        f"{row.group.model} {row.group.cost_type} {row.group.token_type}: {row.cost.amount}"
    )
```

Expect eight rows for each model. Five have the cost type `tokens`, one for every token type, such as `cache_read_input_tokens`. The other three are one row each for `web_search`, `code_execution`, and `session_usage`. The printed `row.cost.amount` is a decimal string in cents, so `"41280.000000"` is $412.80.